Swapping a tool or rewriting the system prompt in the middle of a Messages API conversation carries a risk for Claude's earlier reasoning. The thinking blocks that hold that reasoning are checked when an application sends them back from previous turns, and an edit to the system prompt, tools or earlier messages can leave later blocks invalid. Including a block in the request is therefore not enough to guarantee that Claude can use it. The checks that make the decision are called preserved thinking.